`BetaSpendSummary` is the row type in the `data` array returned by `GET /v1/organizations/spend_limits/effective`, the Claude API's beta List Effective Spend Limits endpoint for Claude Enterprise organizations (Claude Console organizations are not supported). One row exists for each (member, period) pair for which the member resolves a spend limit. The nine fields of a row are `actor`, `amount`, `auto_raise`, `currency`, `period`, `period_to_date_spend`, `scope`, `source` and `spend_limit_id`.